Chiara is writing a typed configuration file for a build agent and wants the compiler to flag a misspelled tool such as `"Bsh"`. She has been maintaining her own union of string literals.

The TypeScript Agent SDK's `BUILTIN_TOOL_NAMES` constant can generate that union. It is a readonly tuple of the names of Claude Code's built-in tools in alphabetical order, such as `Agent`, `Bash`, and `Read`. Because the type is a tuple of string literals, indexing it with `number` gives a union type of the names:

```typescript
import { BUILTIN_TOOL_NAMES } from "@anthropic-ai/claude-agent-sdk";

type BuiltinToolName = (typeof BUILTIN_TOOL_NAMES)[number];

const picked: BuiltinToolName[] = ["Bash", "Read"];
```

MCP tool names aren't included, and some built-in tools are left out too, so Chiara's configuration type needs a looser field for those names. The constant is alpha and requires Agent SDK v0.3.301 or later.